The stub `/authorize` and `/token` handlers in the example Express MCP server for lazy authentication let that server act as its own authorization server. Lazy authentication is the Claude connector pattern in which OAuth sign-in waits until a protected tool is called. Because the example issues its own tokens, its protected resource metadata lists its own base URL:

```ts
authorization_servers: [BASE_URL],
```

Once you change `authorization_servers` to point at your real issuer, delete both stubs.